**Question:** My team avoids anything gated behind a beta header. An older design doc rules out search result content blocks on Amazon Bedrock for that reason. Does the objection still hold?

**Answer:** It has been out of date since November 21, 2025. On that day, search result content blocks became available for Claude on Amazon Bedrock with no beta header required. A Bedrock integration could include these blocks from then on without opting in through any beta header, so your team's rule no longer excludes them. The November 21, 2025 change was specific to Amazon Bedrock and to search result content blocks, so update only that line of the design doc. Anthropic documents the feature under "Search results."